Which workspace does a Claude API call belong to when the key behind it is scoped to the whole organization? For personal and service account keys with that scope, the caller answers by sending the workspace ID along with the request. Its place is the request header `anthropic-workspace-id`, which the Anthropic Go SDK can fill through an option applied to an individual request. Go applications that authenticate in another way can also look at Workload Identity Federation, which is available beside API keys.